**Checking session, sandbox and Chrome details from VS Code**

Three dialogs arrived in Claude Code's VS Code extension on September 22, 2026, with version 2.1.280. To see which model, account, version and server details a session has, open the Status dialog by typing `/status`. For the sandbox mode, excluded commands or the unsandboxed fallback, use the Sandbox dialog, reached through the panel menu or `/sandbox`. When the need concerns the Claude in Chrome extension, such as its status, its enabled-by-default setting, or its install, reconnect and permissions pages, choose the Claude in Chrome dialog in the panel menu or type `/chrome`.